**Seeing the same elicitation twice**

An application reading both the primary and child streams of a beta Managed Agents session on Amazon Bedrock can meet one `agent.mcp_elicitation` (an MCP server asking a person to act) in two places. This happens when a child thread made the tool call: each stream gets a copy, the `id` is identical, and only one response should be sent. The primary stream's copy says which child thread is involved, while the child's copy, and any elicitation from the primary thread itself, shows null in that field, `session_thread_id`.